Upgrading a fitness coach's workout-plan writer from Claude Opus 4.8 to Claude Opus 5, a developer looks at `claude-opus-4-8` and reasons that the new name must also end in two numbers, with a zero filling the second slot.

No zero belongs there. Claude API model IDs from the 4.6 generation onward follow `claude-{name}-{major}[-{minor}]`, and major-version releases drop the minor segment entirely:

```text
Claude Opus 5      claude-opus-5
Claude Sonnet 5    claude-sonnet-5
```

The second number appears only when the release has a minor version:

```text
Claude Sonnet 4.6  claude-sonnet-4-6
Claude Opus 4.6    claude-opus-4-6
Claude Opus 4.7    claude-opus-4-7
Claude Opus 4.8    claude-opus-4-8
```

The workout-plan writer therefore sends `claude-opus-5`. Short as it is, that ID names a single fixed snapshot and is not a pointer to later releases.